A weather-analytics startup bundles a long sensor log inside one of its Claude plugins. A pre-connection check returns a warning about scanning, which puzzles the developer because her organization has plugin scanning turned off.

The warning is `marketplace_sync_plugin_not_scannable`, from marketplace validation in the Plugins API for Claude Enterprise organizations. It is validation's estimate that the plugin's files are too repetitive for the content scan, and the report includes it whether or not the organization scans plugins. The scan refuses a version whose files together unpack to more than 50 times the size of the archive Anthropic stores, a limit Anthropic can change. Removing or shortening the log is the remedy.

Being a warning, it does not make `valid` false. Its absence proves little either, since a scan can end `errored` without this warning having appeared.